**Decision guide: whether and how to show MCP log and progress notifications**

Model Context Protocol (MCP) servers can send log messages and progress updates while a tool runs, which lets an application give users real-time feedback such as progress bars, status messages and detailed logs. The questions below help a team decide what to do with them.

**Is support required?** No. Implementing these notifications is entirely optional, because they exist purely to improve the user experience. An application has three choices: ignore them completely, show only certain types, or present them in whatever way suits the product.

**Do users wait on slow tools?** This is the case the feature is meant for. Without notifications, a person typically sees nothing between the moment Claude calls a time-consuming tool, for example one that processes data or researches a topic, and the moment it completes. During that wait the user has no way to know whether the tool is still working or has stalled. An application with such tools gains the most from showing feedback.

**What kind of application is it?** The presentation method follows from the application type:

- A CLI application can simply print messages and progress to the terminal.
- A web application pushes updates to the browser, using WebSockets, server-sent events or polling.
- A desktop application updates progress bars and status displays in its UI.

**Should everything be shown?** Not necessarily. Since displaying only certain types is allowed, a desktop application might move a progress bar and leave log messages hidden, while a command-line tool might print both kinds as they arrive.